**Q: I'm new to Claude Platform's Linked billing beta. What's the overall sequence for connecting a customer so their Claude organization pays for requests?**

There are three steps. First, your back end creates a user profile, the record in your organization that stands for the customer, once, and stores its ID. Second, when the customer clicks your link button, your back end sends a pushed authorization request to `auth.claude.com` and redirects the browser to the approval page. Third, after approval the browser comes back to you with a code. Your back end checks the callback's `state` and `iss`, then exchanges the code for a connection ID and OAuth tokens and stores them. Claude Platform OAuth is in beta, so endpoints and parameters can change.